Rafael's batch job calls an agent through the Claude Agent SDK for Python and sometimes dies with nothing but "exit code 1". To decide whether to retry, he has been searching error text with regular expressions, which keeps breaking.

Version 0.2.140 added and exported `ResultError`, a subclass of `ProcessError`. When the CLI exits after a terminal error result, the SDK raises `ResultError` in place of the bare exit-code error. The exception carries `subtype`, `errors`, `result`, `api_error_status`, `terminal_reason`, `session_id` and the raw `data` dict, so callers can branch on the failure reason without string matching.

```python
try:
    await run_job()  # his own function that uses the SDK
except ResultError as e:
    print(e.subtype, e.api_error_status, e.terminal_reason, e.session_id)
```

Because it subclasses `ProcessError`, his existing `except ProcessError` handlers still catch it.